A database administrator is comfortable with SQL but has never set up a compiled project, and the build files, tests and reviews look like the hard part. The `vsql-extension-builder` skill in the VillageSQL Skills plugin takes on those chores when building extensions for VillageSQL, which is MySQL with extensions. Its workflow generates the project scaffold, or starting skeleton, from GitHub templates. It handles the CMake build configuration and runs tests automatically. For review, three code-review agents work in parallel, named Reuse, Quality and Efficiency. A CTO critic checklist audit is also part of the process, CTO being one of the workflow's five personas. She starts it by invoking `/vsql-extension-builder` with a description of the extension.